**Keeping laptops and servers in step**

Yolanda plans updates for 200 laptops and a dozen Linux servers on which root installed Claude's programs. She wonders whether the servers must change on the same day as the laptops, and whether the server copies update themselves.

Her devices have `sshHostProgramsPreinstalled` set to `true`, so Claude Desktop's SSH remote sessions run the remote server and Claude Code from `/usr/libexec/claude-desktop-ssh` on each host. Claude Desktop 19.39161.1 or later also accepts older copies of these programs. Earlier versions need exactly one version of each program, and a Linux host with no accepted version is refused.

Claude Desktop starts the preinstalled Claude Code with its background updates turned off, so Yolanda installs new versions herself. The Claude Desktop release notes list each release's `Bundled Claude Code version` and `SSH helper version`.